Listening to a session occupies the terminal, so a developer prototyping a translation agent for a subtitling studio wonders how one script can listen and send together.

For a Claude Managed Agents session, the Anthropic CLI answer is process substitution, which runs the stream command and holds its output on a file descriptor while the script carries on:

```sh
exec {stream}< <(ant beta:sessions:events stream --session-id "$SID" \
  --transform '{type,text:content.#(type=="text").text,err:error.message}' --format jsonl)
```

The `--transform` path cuts each event down to `type`, `text` and `err`, and `--format jsonl` emits JSON lines. Next the script waits with `sleep 1`, sends its message with `ant beta:sessions:events send`, and reads events from `$stream`. When reading is finished, it closes the descriptor:

```sh
exec {stream}<&-
```

The complete loop requires `ant` 2.14.1 or later, plus `jq` for parsing each event.